# Decision guide: which Zoom Video SDK callback receives the request or message?

This guide covers `IZoomVideoSDKDelegate`, the callback interface of the Zoom Video SDK for Windows, as listed in `delegate-methods.md` in the Zoom plugin of anthropics/knowledge-work-plugins. Some callbacks pass a handler object, while others only report a result.

**Is the session asking for a password?** Use `onSessionNeedPassword`. If the password was incorrect, `onSessionPasswordWrong` fires. Both pass an `IZoomVideoSDKPasswordHandler*`. A successful join arrives in `onSessionJoin()`, SDK errors arrive in `onError(ZoomVideoSDKErrors errorCode, int detailErrorCode)`, and departure arrives in `onSessionLeave`, which exists with no argument and with `ZoomVideoSDKSessionLeaveReason reason`.

**Has cloud recording status changed?** `onCloudRecordingStatus` passes an `IZoomVideoSDKRecordingConsentHandler*`. When a user gives consent, `onUserRecordingConsent` is called.

**Is it a camera control request?** An incoming one reaches `onCameraControlRequestReceived` with an `IZoomVideoSDKCameraControlRequestHandler*`. The outcome of a request reaches `onCameraControlRequestResult(IZoomVideoSDKUser* user, bool isApproved)`.

**Is it a remote control request?** `onRemoteControlRequestReceived` passes an `IZoomVideoSDKRemoteControlRequestHandler*`. Status changes go to `onRemoteControlStatus`, and the service installation result goes to `onRemoteControlServiceInstallResult`.

**Is it a chat message or a command?** These are separate groups. Chat uses `onChatNewMessageNotify` for new messages, `onChatMsgDeleteNotification` for deletions and `onChatPrivilegeChanged` for privilege changes. The command channel has two callbacks:

```cpp
void onCommandReceived(IZoomVideoSDKUser* sender, const zchar_t* strCmd) override {
    // Called when command received
}

void onCommandChannelConnectResult(bool isSuccess) override {
    // Called when command channel connection result
}
```